**Q: I've used Zoom's REST API for years and already have OAuth tokens working, plus an old JWT app token from the Marketplace. I assume I can hand one of those to the Meeting SDK as its signature?**

You can't treat them as the same thing. Zoom REST API OAuth tokens and Marketplace JWT app-type tokens are not Meeting SDK signatures. The Meeting SDK Signature Playbook, in the partner-built Zoom plugin for Claude, tells Claude to stop and clarify exactly this point whenever a developer is mixing those tokens in. A Meeting SDK signature is generated on your server, with the SDK Secret kept there, and its payload typically carries fields such as `sdkKey`, `mn` (the meeting number), `role`, `iat`, `exp` and `tokenExp`.